**One Mythos model drops out when switching to Anthropic-managed Google Cloud**

Four Mythos models are listed for the beta advisor tool on the Claude API, and only three of them carry over to Claude Models on Google Cloud (Anthropic managed). A developer porting a Messages API request in which an executor model asks an advisor model for a plan will find Claude Mythos 5, Claude Mythos 5.1 and Claude Mythos 5.2 on the Google Cloud list. The fourth, missing from it, is Claude Mythos Preview.